**Q: I tried passing `effort="medium"` straight into `client.messages.create` in Python. Is that the right spot?**

No. In the Claude Messages API, `effort` is a key nested in the `output_config` object, and it sets how many tokens Claude spends on the response. The Python call looks like this:

```python
import anthropic

client = anthropic.Anthropic()

response = client.messages.create(
    model="claude-opus-5-6",
    max_tokens=4096,
    messages=[{"role": "user", "content": "Compare queues and event streams"}],
    output_config={"effort": "medium"},
)

for block in response.content:
    if block.type == "text":
        print(block.text)
```

The value is optional. When you send none, the model runs at its default level, and naming that default yourself gives exactly the same behavior as omitting it. Claude Opus 5.6 defaults to `medium`, so this particular request would behave the same without the `output_config` line.